Defects on Amara's mobile banking team turn up late, so people check Claude's work several times over. Engineers run some checks before opening a PR, but not consistently. Anthropic's article "The path to an AI-native SDLC" calls that the Crawl level of the Test stage and describes two higher levels.

At Walk, the team's CLAUDE.md tells Claude to run the build, tests and lint before saying the work is done. Claude fixes problems and shows the results, and engineers step in if Claude gets stuck or needs a decision. At Run, before a PR opens, Claude also uses verification loops with skills like `/code-review` to find bugs and `/verify` to check that the change works in the app. Evals, test cases that define correct results, use real tasks to show whether changes to Claude's setup make its work better or worse.